**Portability note: token counting with thinking blocks is described for the Claude API**

Teams that run one codebase against several platforms should know the scope of each behavior they depend on. Preserved thinking, on models such as `claude-opus-5-6` and `claude-haiku-5-5`, is available on the Claude API, Amazon Bedrock, Claude Platform on AWS, Google Cloud and Microsoft Foundry. The token counting rules below are documented for the Claude API, so don't assume them for a deployment on another platform.

The rules concern the prefix check, which fails when something before a thinking block changed after Claude produced it, or when a thinking block between others was left out or moved.

1. **A count can be rejected.** If the history was edited ahead of a thinking block, the counting request can come back with the 400 error that a Messages request gets:

   ```text
   messages.1.content.0: Invalid `signature` in `thinking` block. The block is bound to a different conversation. Remove the block, or set `thinking.block_binding.prefix_mismatch_behavior` to "drop_block".
   ```

2. **The beta control is accepted.** Token counting takes `prefix_mismatch_behavior`, and it needs the header that Messages requests use for this setting. There is no separate one for counting:

   ```text
   anthropic-beta: thinking-binding-controls-2026-08-01
   ```

   ```json
   {
     "thinking": {
       "type": "adaptive",
       "block_binding": {
         "prefix_mismatch_behavior": "drop_block"
       }
     }
   }
   ```

3. **Dropped blocks don't add to the total.** The number covers what remains after any thinking blocks were dropped.

4. **Nothing lists what was dropped.** A Messages response sent with the beta header has an `input_transformations` array that names each dropped block by `path` and `reason`. The counting response returns no such array, so code that reads it must work from Messages responses.